**"Open a new role" in Claude Cowork**

"Open a new role" is an Anthropic use case for Claude Cowork, aimed at HR work and estimated at 10 minutes. Cowork runs an intake with the hiring manager, which is a guided conversation about the new position, and then writes a role spec from the answers. The result is a consistent role spec produced without a kickoff meeting.